**Q: Can't find an EFS control I expected, and I've got an error code I don't recognize. Where do I look? We're a platform serving Claude to our own customers.**

Go to the Enterprise Frontier Safeguards (EFS) troubleshooting guide written for companies that serve Claude to their own customers. Both of your symptoms are within its scope, which spans three topics: missing controls, error codes, and refused changes. EFS is in beta.

One rule to keep in mind if you've linked an internal organization (the separate one for your staff's use of Claude) to the organization that carries customer traffic: after linking, only a person who is an admin of all the linked organizations can make changes in the Verification Portal.